A training coordinator named Ingrid is writing an internal guide for new staff and is stuck on one question: her colleagues see Claude in Cowork and also inside their Office apps, and they ask whether these are the same thing.

They are different tools for different moments. Claude inside Cowork builds finished deliverables across many sources. Claude inside Microsoft 365, the add-in for Word, Excel, PowerPoint and Outlook, is meant for a file that someone is already working on: it refines, debugs and shapes that file, and it carries the file's context into other documents being built.

Ingrid's guide can give each tool an example. A colleague who has a pile of inputs and no document yet starts in Cowork. A colleague who has a half-finished workbook or memo open on screen asks Claude inside Microsoft 365.